**check-quality.sh example script**

The script check-quality.sh is the example for the Code Quality Checks pattern, a PostToolUse command hook, in the hook patterns reference of Anthropic's plugin-dev plugin for Claude Code. It reads its input with `input=$(cat)` and extracts the edited path with `jq -r '.tool_input.file_path'`. Only when that path ends in .js or .ts does it run `npx eslint "$file_path" 2>&1 || true`.

```bash
#!/bin/bash
input=$(cat)
file_path=$(echo "$input" | jq -r '.tool_input.file_path')

# Run linter if applicable
if [[ "$file_path" == *.js ]] || [[ "$file_path" == *.ts ]]; then
  npx eslint "$file_path" 2>&1 || true
fi
```